Thirty days, counted from creation, is the lifetime of the environment that Claude uses when a chat has to run a longer task remotely. Within that period, a few idle minutes are enough for the virtual machine to be stopped, at which point the disk is kept as an encrypted snapshot. Every chat requiring such a machine receives a separate one that Anthropic manages. These rules describe the isolated cloud environment of the unified Claude experience, which Team organizations see in their settings as Chat and Cowork unified.